**Q: A tool in this chat produced a spreadsheet and an image, but neither is in the tool result I got from the Compliance API. Where did they go?**

A `tool_result` block from the Claude Compliance API's Get chat messages endpoint carries only text in its `content` array. Generated files, such as your spreadsheet, are surfaced in the message's `generated_files` list. Other non-text item types, including images and links, are omitted, so an image returned as a tool-result item does not appear in `content`.

Two more fields help you interpret the block. `tool_use_id` is the ID of the `tool_use` block that the result responds to, which lets you match a result to its call, and it can be null. `is_error` is true when the tool reported an error.